# Questions and answers on adapting the Claude Security workflow

These answers concern the sample pull request workflow for the Claude Security plugin for Claude Code, run as a GitHub Action.

**What changes for a repository with a merge queue?**
Uncomment the `merge_group:` trigger. The job's `if` condition, which must be kept, skips merge queue runs, and a skipped run counts as passing. The same condition skips Dependabot's runs on branches of the repository.

**Can draft pull requests be scanned?**
Yes, by setting `scan_drafts: "true"` on the scan step.

**Which inputs trade money for depth or speed?**
`change_scan_effort: high` makes the search harder at a higher cost, and `fast_mode: "true"` makes scans faster at a higher price. A separate input, `model`, selects the model, for example `opus`.

**Why does the workflow have a second job?**
With `suggest_patches: later`, fixes are drafted after the first job has ended:

```yaml
claude-security-fixes:
  needs: claude-security
  if: ${{ !cancelled() && needs.claude-security.outputs.report != '' }}
  runs-on: ubuntu-24.04
  timeout-minutes: 240
  steps: *steps
```

The line `steps: *steps` reuses the first job's steps, which now receive that job's `report` output. The resulting second review comes about 9 to 13 minutes after the first on a small pull request.

**Can fixes be turned off, and can they be committed unread?**
The value `"false"` for `suggest_patches` leaves them out. When they are on, review each before committing it, since AI agents write them.

**What does an organization with an action allowlist need?**
If it allows only listed actions, it must add `anthropics/claude-code-action`, `oven-sh/setup-bun` and `actions/upload-artifact`.